Invoices, payments and expenses, along with contacts, tasks and events, are the types of business data named on one Claude marketplace listing, which adds that other business data is covered as well. The product that can work with all of these is the Zoho Solo MCP connector, also called the Zoho Solo MCP Server, which AI assistants use to manage daily business operations in natural language.